**Q: There's a "Knowledge Work" marketplace in our Claude org settings and none of us added it. Did someone install it by mistake, and can we get rid of it?**

Nobody installed it by mistake. Knowledge Work is an Anthropic-built plugin marketplace, and it is added to Claude Team and Enterprise organizations by default.

If it isn't relevant to your teams, someone who manages organization plugins, such as an Owner or Primary Owner, can remove it. Go to Organization settings > Plugins & skills and click the "Marketplaces" tab. Find Knowledge Work, click the menu button in the upper right corner, and select "Remove."